**Q: I've just installed Anthropic's Small Business plugin. Is there a sample anywhere of what a monthly profit write-up is supposed to look like?**

Yes. The plugin lives in the GitHub repository anthropics/knowledge-work-plugins, and its month-end-prep skill includes a worked example of a P&L narrative, meaning a written summary of a month's profit and loss. Inside that skill's folder the file is `reference/examples/pl-narrative.md`. The example uses a sample business, Cascade Candle Co., a small direct-to-consumer candle maker that sells primarily through Shopify and at occasional local markets. It takes the company's March 2024 figures, shows the narrative an owner would read, and then lists what makes that narrative work.